# What to decide before running `/new-sdk-app`

`/new-sdk-app` is the interactive command in Anthropic's Agent SDK Development Plugin that walks you through creating a Claude Agent SDK application. According to the plugin's README, the plugin is included in the Claude Code repository, and its commands and agents become automatically available once Claude Code is installed. The command asks five things, and you can settle the answers in advance.

**Which language?** Choose TypeScript or Python.

**What is the project called?** If you have a name, pass it as an argument, as in `/new-sdk-app my-project-name`. If you run `/new-sdk-app` alone, the command asks you for the name.

**What type of agent is it?** The choices are coding, business and custom.

**Where do you want to start?** You can pick a minimal starting point, a basic one, or a specific example.

**Which tooling do you prefer?** The options are npm/yarn/pnpm or pip/poetry.

Several other matters need no decision from you, because the command handles them. It looks up the latest Agent SDK version and installs it. All necessary project files and configuration are created for you, along with two environment files, `.env.example` and `.gitignore`. You also receive a working example tailored to your use case.

A customer support project, for instance, can be started with this line:

```bash
/new-sdk-app customer-support-agent
```

That invocation creates a new Agent SDK project for a customer support agent, sets up the TypeScript or Python environment, and installs the latest SDK version.